**Q: I'm reviewing a junior's model built with the merger-model skill. Which financing effects does the skill flag as easy to miss, and whose tax rate applies?**

Two interest items are singled out in the notes of the merger-model skill in Anthropic's anthropics/financial-services repository. It warns not to forget the foregone interest income on cash used, meaning the interest that cash would otherwise have earned, and the new interest expense on debt raised. On tax, the skill says the rate applied to synergies and to interest adjustments should match the acquirer's marginal rate. Synergies and both interest lines appear after tax in its pro forma earnings per share table.